"Organization deleted" is the confirmation message that Claude Console displays when an organization has been successfully deleted. It appears in the upper right corner of the screen. A Console Admin sees it at the end of the deletion flow, after typing the confirmation phrase in the modal and clicking "Delete this organization."